The `financial-statements` skill belongs to the finance plugin in Anthropic's knowledge-work-plugins GitHub repository. Alongside its workflow for generating an income statement, it carries supporting reference material: notes on cash flow statement presentation under ASC 230 / IAS 7, a balance sheet reference format, a cash flow statement reference format built on the indirect method, a list of eight common period-end adjustments and a list of six reclassifications. The skill states that it does not provide financial advice and that qualified financial professionals should review all statements before they are used in reporting or filings.